# Troubleshooting: 400 errors while reading a local session transcript

This entry covers `GET /v1/compliance/apps/sessions/local/{session_id}/messages` in the Claude Compliance API, which returns the messages of a session that ran on a user's machine. Each failure below is HTTP 400 with type `invalid_request_error`.

## "The page parameter is not a valid cursor for this request."

The server could not accept the `page` value, the opaque token copied from a previous response's `next_page`. Check these causes:

- The token was truncated or altered after you stored it.
- A different endpoint issued it, or it was issued under a different parent organization.
- It belongs to another session, or to another sort order. On this endpoint each cursor is bound to the session and the `order` it was issued for.

Resend the unmodified `next_page` value to the endpoint and session that issued it, keeping `order` the same. The local session list returns this same message for a token it cannot decode.

## "The page cursor has expired."

A walk is one pass through the pages, and its cursors expire 24 hours after the walk began. The full message is:

```text
The page cursor has expired. Restart the walk without a page parameter; results will reflect the current retention boundary.
```

Start again with no `page` parameter. The new walk applies the retention boundary in effect at its start, so messages that aged out of the retention period in the meantime are no longer returned.

## A rejected truncation parameter

`tool_use_input_max_bytes` and `tool_result_max_bytes` each accept a positive byte count or `-1`, which selects the server maximum. A value such as `0` fails validation. The remote transcript endpoint, `GET /v1/compliance/apps/sessions/remote/{session_id}/messages`, applies the same rule to both parameters.